**Do my prompts end up sitting in my customer's bucket?**

New to Enterprise Frontier Safeguards (EFS) on Claude Platform. My platform adds its own prompts and instructions to each customer's requests. If a customer holds their own bucket, is that text stored there, and can they open it?

**Answer:** It is stored there, in encrypted form. The prompts and instructions you include in that customer's traffic are kept in their bucket as Sealed Safety Data, and the customer's team can't read Sealed Safety Data. That protection applies to the sealed copy. The same bucket's Transcripts, which are readable copies of prompts and responses, and its Safety Cases can be read by their team and reveal part of your text.